Prospects trying a market-research product get one free agent-written report, and the founder will spend no more than five dollars on each. Right now she checks usage by hand and kills sessions that look expensive.

Claude Managed Agents (beta) supports a hard dollar cap called a session budget. Set `budget` when the session is created. The amount is expressed in cents, so "500" means $5.

A session that reaches the cap pauses with `budget_reached`. It stays paused until the budget is changed or removed, and either action lets it resume. That suits the trial: when a prospect upgrades to a paid plan midway through a report, the backend raises the budget or takes it off, and the session continues.